Before booking a design review for a new heat exchanger, a project coordinator needs to list what the attendees will receive from the comparison of candidate designs.

The trade-study-report skill in the Claude for Manufacturing plugin produces four outputs. The scored comparison table sets options against criteria, weighted and ranked. The sensitivity analysis, which varies the criterion weights, reports the flip points where the winner changes, the most decision-sensitive criterion, and the regime-by-regime winners. The decision memo gives the recommendation, reasoning, sensitivity finding, ruled-out options with their cause, and residual risks. The constraint compliance summary lists disqualified options separately from the ranked ones, each with the requirement it violated. Claude prints all four in full in the reply.